Payhawk's plugin for Claude, a spend management plugin in the Claude marketplace, covers the work of managers and approvers. They can see everything that is waiting on them and review an expense together with its documents and policy context. After the review, the manager or approver can approve the expense or return it without leaving Claude.